A video-game studio generates character dialogue with several Claude models, some through the Claude API and some through Google Cloud. A partner team works on Microsoft Foundry. Everyone wants the SDK to try another model after a refusal, and they need to know where that works.

Client-side fallback is the SDK middleware that retries a refused Messages API request on models you list. Four platforms share one model list: the Claude API, Claude Models on Google Cloud (Anthropic managed), Claude Models on Google Cloud (Google managed), and Microsoft Foundry (hosted on Anthropic). On them it is in beta for:

- Claude Fable 5.2, Fable 5.1, and Fable 5
- Claude Mythos 5.2, Mythos 5.1, and Mythos 5
- Claude Opus 5.6, Opus 5.5, and Opus 5
- Claude Sonnet 5.6 and Sonnet 5.5
- Claude Haiku 5.5

The partner team should confirm that its Foundry deployment is hosted on Anthropic, because the Azure-hosted list is shorter.